A user who exports unidentified counterparty addresses from TRES is meant to receive more than a file. The hand-off states the count of unique unidentified addresses and the total transactions that involve them, links to the XLSX workbook, and afterwards describes the purpose of the "Contacts" and "Address details" tabs. Those presentation instructions are given to Claude by the tres-export-3rd-party-contacts skill of the TRES Finance plugin for Claude Code.